**Clarify in the Claude marketplace**

Clarify is a CRM (customer relationship management) integration found among the plugins in the Claude marketplace, at claude.com/marketplace/plugins/clarify. Its tagline reads "Query your CRM. Create records. Ask anything." A user who connects Clarify to Claude works with the CRM in natural language, asking for what is needed in conversation. The listing frames the shift this way: "Stop clicking through interfaces. Just ask what you need."

According to the listing, the plugin covers both reading and writing. Users can retrieve records, create new ones and update existing ones. They can also analyze their pipeline and generate insights, all through conversation. Deals, companies, people and meetings can be queried without switching apps.

Several of the plugin's tools are named for this record and data work. Four of them carry "records" in their names: `get-records`, `create-records`, `update-records` and `merge-records`. Alongside these sit `query-data` and `add-comment`. Two further tools, `get-current-user` and `get-schema`, complete this group.

The listing also makes two statements about how a user's data is handled once Clarify is connected: the user's Clarify data is retrieved in real time, and permissions are respected.